Every response gets appended to the history in a grant-writing assistant, with no exceptions. One day a response is cut off with `stop_reason` set to `max_tokens`, and it holds an `mcp_tool_use` block that has no result. The app also runs budget simulations as async tools, meaning calls that keep running and report back later.

This response should not be appended. On the Claude Messages API, a server tool or MCP connector call is unfinished when no later block in the response carries its `id` as `tool_use_id`. If such a response stopped for any reason other than `pause_turn` or `tool_use`, the async tool loop leaves it out of `messages`; `max_tokens` is one example of such a value.

Dropping the response has a prompt caching cost. After a response that was left out, a late result (one sent after the call's first result) can invalidate the cache from the previous result on.